**Withdrawing an unsafe tool from sessions in progress**

A release takes away a tool for safety reasons while many conversations on Claude Opus 5.6, a model with preserved thinking, are still active. Fresh conversations just start with the new `system` and `tools`. Active ones shouldn't be skipped, yet deleting the tool from their `tools` would make the thinking already there invalid, unless the tool is a deferred one. Append a system message holding a `tool_removal` block instead, sent with the applicable beta header. When the safety change is to an instruction, an appended system message stating the new instruction does the job.